**Q: I'm new to this plugin. When records don't match, does data-consolidate just tell me how many failed?**

It gives more than a count. Step 6 of the `data-consolidate` skill in Claude for Manufacturing puts every unmatched record into one of eight mismatch classes, defined in `reference/mismatch-classes.md`. Each class is reported separately, with counts and example rows.

Order matters too. The date window class, for mismatches caused by sources covering different date ranges, is checked first. The skill gives two reasons: that class explains most large mismatch counts, and reporting the other seven classes on top of an unnoticed window gap sends someone chasing problems that do not exist.